A small game studio pays for the Claude Team plan. Its producer, Devin, assumes that the terminal coding tool needs a separate purchase for each programmer. He also notices that one engine programmer works with Claude far more heavily than everyone else.

Devin doesn't need to buy anything extra for access. Claude Code, the command line tool that brings Claude models into the terminal, is included with every Team plan seat. Each person at the studio who holds a seat can install it and sign in with their Team account.

The heavy user is a separate question, and it concerns the amount of usage rather than access. On the Team plan, Premium seats offer more usage for team members with heavier workloads, so a Premium seat suits the engine programmer.